**What thinking does during generation**

Thinking, on Claude Platform, gives a supported model such as Claude Opus 5.6 room to work before it commits to an answer. In that room Claude restates the problem, tests approaches, checks results, and drops paths that don't hold up, and then it writes the answer from that work. The room matters because a response is written one token at a time, a token being a word or part of one. With no thinking, the opening words are already the answer.